An astronomy Q&A bot merges its summary into the start of the first surviving message. When the developer runs captured traffic through `prefix_diff.py`, the script from the preserved-thinking migration workflow that compares requests, the surviving turns go unchecked.

The placement explains it. For on-demand compaction (beta `compact-2026-09-04`), the Claude API accepts the `compaction` block in two forms, but the script checks the kept turns in only one: the block as an `assistant` message of its own. It does not check them when the block is the first content block of the first kept message.

Switching forms enables the check:

```python
messages = [{"role": "assistant", "content": [block]}] + kept_turns  # Python
```

The script then compares against the earlier request by aligning on a kept `thinking` block that both requests carry.